**Resumable Messages: the two exits of a resume loop (Python SDK)**

Resumable Messages (Claude API beta, header `resumption-2026-10-08`) continue a paused turn each time the client sends back a resumption token. The loop that does this has two exits. One is a response whose `stop_details` has no `available` token. The other is a limit that the application chooses, needed because one turn can pause many times. Here the limit is a request count, and no tools are used:

```python
import anthropic

client = anthropic.Anthropic()
user = {"role": "user", "content": "Write a 20,000-word guide to SQL indexes."}
blocks = []
setting = {"type": "enabled"}

for _ in range(8):  # the application's own limit
    messages = [user]
    if blocks:
        messages.append({"role": "assistant", "content": blocks})
    with client.beta.messages.stream(
        model="claude-opus-5-6",
        max_tokens=32768,
        messages=messages,
        resumption=setting,
        betas=["resumption-2026-10-08"],
    ) as stream:
        response = stream.get_final_message()

    resumption = None
    if details := response.stop_details:
        match details.type:
            case "max_tokens" | "server_timeout" | "pause_turn":
                resumption = details.resumption
    if not (resumption and resumption.type == "available"):
        break  # no available token

    blocks.extend(response.content)
    setting = {"type": "enabled", "token": resumption.token}
```